Skills, as Anthropic's Claude Cowork Product Guide describes them, are pre-written playbooks for common deliverables and team workflows. The guide says they materially improve output quality, and it recommends using them early and often with Claude Cowork. For a team that has recurring workflows, the guide suggests considering a custom skill built for those workflows.